Finding a dashboard or document made with Claude last week depends on the plan. A Free plan user has to return to the original conversation, because on Free each artifact (an output Claude builds in a window beside the chat) remains with the conversation it came from. Someone on a paid plan doesn't need that conversation. Everything they make is stored independently of it, ready to be reopened, edited further or shared with other people, and the place that holds it is the Artifacts tab.